The Step 5 comparison in the estate-and-tax-brief skill, part of Claude for Financial Advisors, checks each account and position against the estate plan on two questions. The first is whether the titling matches, for example when the plan says "held in the Smith Family Trust" but the account is still titled individually. The second is whether the named beneficiary matches the plan's intent. Examples of a mismatch there include an ex-spouse still listed, a minor named directly with no trust or UTMA wrapper, or no beneficiary on file where one is expected.